Writing a client library for the Model Context Protocol (MCP), Diego wants one constant for the longest value he may copy from a request body into an HTTP header. He has searched for the official number and found none.

The absence is deliberate. SEP-2243, the MCP proposal created 2026-02-04 that mirrors request fields into headers on the Streamable HTTP transport, defines no limit on individual header value length, total MCP header size or number of custom headers. Headers are solely an HTTP concept, and HTTP itself (RFC 9110) specifies no header size limits. The appropriate ceiling depends on the deployment environment, which only the service operator can determine.

Diego has no protocol constant to hard-code. He can consult whatever limits a server documents, and his client SHOULD handle `413` and `431` responses gracefully. SEP-2243 records the design as accepted; the current MCP specification is authoritative.